**Selecting and tuning the model behind a Terraform-managed agent**

Picking the model for a Claude Managed Agents agent in Terraform takes one mandatory field, `id`, set to a value such as `claude-opus-5-5`. How hard the model works, the geographic region for inference and the speed mode can be set as well, through the optional `effort`, `inference_geo` and `speed` fields. All four live in the `model` block of `anthropic_beta_agent`, the agent resource of the Anthropic Terraform provider.